**Link and bill a customer: the procedure begins with a test customer**

Linked billing's walkthrough, titled "Link and bill a customer," covers two jobs: linking a customer to an OAuth app on Claude Platform and billing Claude API requests to that customer. The walkthrough starts with a test customer. Linked billing is available in beta on the Claude API, and the beta header `user-profiles-billing-2026-10-01` is needed only on requests that send `billing_policy`. Because Claude Platform OAuth is a Beta Service, its endpoints, parameters and behavior can change, and production use might not be appropriate.